Marisol writes tools for a library catalogue assistant as Ruby classes built on the `BaseTool` class of the Anthropic Ruby SDK. She wants to turn on strict mode for her book-lookup tool and attach a caching setting to it. On version 1.62.0 she has been patching the tool definition by hand just before each request goes out.

The SDK gained a place for such settings in version 1.63.0, released on 2026-08-18. That release added `tool_options` to `BaseTool`, and it covers options such as `strict` and `cache_control`. After upgrading to 1.63.0 or later, Marisol can supply those two options through `tool_options` and remove her patching step.

Version 1.63.0 also carried additions to files and memory stores, along with updates to skills, files and user profiles.